# Study aid: Claude retention rules paired with their exceptions

Most of Anthropic's retention rules come with an "unless" or an "except" attached. Learning each rule together with its qualifier prevents overstating it.

**Conversation content on the Claude API.** Rule: prompts and Claude's outputs are not retained by default. Exception: Covered Models require 30-day retention. That exception has its own exception, which applies when the organization qualifies to use those models with zero data retention.

**Legacy zero data retention (Legacy ZDR).** Rule: customer prompts and responses are not stored at rest once the API response is returned. Exception: storage that is needed to comply with law or combat misuse. The zero data retention article on privacy.claude.com covers what Anthropic still retains.

**Data held by features that need storage.** Rule: it is never used for model training. Exception: the customer gives express permission. Such data is also limited to what the feature technically requires and purged on the shortest practical time to live (TTL), with specifics on each feature's page.

**claude.ai chats, files, and projects in the Compliance API.** Rule: the organization's retention policy applies, as set in claude.ai under Organization settings on the Data and privacy page. Exception: a user deletes the content sooner.

**Local session transcripts in the Compliance API.** Rule: transcripts of sessions on users' machines are stored for 6 years. Exceptions: a finite custom conversation retention period, chosen in that same claude.ai setting, replaces the 6 years; sessions with ZDR in effect are not captured; and with HIPAA readiness enabled, the API captures Cowork and Claude Code local sessions only and keeps their transcripts for 30 days.